Retrying a refused request on another model means detecting `stop_reason: "refusal"` in your own code and resending the request to a second Claude model. Its status is stable on each of these platforms: the Claude API, Amazon Bedrock, Amazon Bedrock (bedrock-runtime), Claude Platform on AWS, Claude Models on Google Cloud in both the Anthropic managed and Google managed forms, and Microsoft Foundry.